Priya runs IT for a logistics company. At 10 a.m. she edited two things for her developers' coding assistant: an ordinary setting and the list of available models. By lunch, an engineer with a terminal session open since morning had the first change but still saw the old models.

That is how Claude Code behaves when a developer is signed in to an organization managed from the Enterprise Admin Console. Claude Code downloads the current console settings every time it starts. An open session checks again every hour and applies most changes without a restart.

Three kinds of change wait for the next start: the connection (the provider or gateway on the console's **Connection** page), the **Model list**, and the OpenTelemetry export. For those, Priya asks the engineer to exit Claude Code and start it again.